The `anthropic-user-profile-id` header carries an end customer's user profile ID on Enterprise Frontier Safeguards (EFS) requests to Claude Models on Google Cloud (Google managed). EFS is in beta, which Google Cloud calls Preview. A platform sends the header on every request it makes for an end customer. The SDK sets it from a parameter, which in Python is `user_profile_id` on `client.messages.create`. If your platform forwards end customers' headers, overwrite this one.